# Four Bundled Skills in Claude Code

Some entries in Claude Code's `/` menu are skills that come bundled with the product and are invoked like any other command, at the start of a message. Four of them cover API work, approval policies, browser tasks, and code review.

The `/claude-api` skill serves projects built on Anthropic's platform. It loads Claude API and Managed Agents reference material for the language your project uses. Twelve subcommands are available: `migrate`, `upgrade`, `api-version`, `managed-agents-onboard`, `managed-agents-secure`, `prompt-audit`, `harness-audit`, `cost-optimize`, `latency-optimize`, `build-eval`, `hillclimb`, and `preserved-thinking-migration`.

Policy work goes to `/claude-approvals [what to change or explain]`, which edits, explains, or tunes a Claude Approvals policy file or classifier. Two conditions apply: Claude Code v2.1.331 or later, and feature-flag fetching.

For the browser, `/claude-in-chrome [task]` has Claude carry out a task through Claude in Chrome, such as testing a page, filling a form, or reading console logs. It is available when Chrome integration is enabled for the session, for example by launching with `claude --chrome`, or when Claude Code can offer to install the extension. The similarly named `/chrome` command has a separate job: configuring Claude in Chrome settings.

Finally, `/code-review` (alias `/review`) checks code for correctness bugs. Its target is the current diff unless you pass a PR number, branch, or path. It accepts `low`, `medium`, `high`, `xhigh`, `max`, or `ultra`, and `ultra` runs a deep cloud review.

```
/claude-api prompt-audit
/claude-approvals explain this policy file
/claude-in-chrome read the console logs on the checkout page
/code-review medium src/checkout
```